Learning is the last of six groups in the onboarding checklist of the hiring-screener skill, which belongs to Anthropic's Small Business plugin. It holds the SOPs (standard operating procedures) relevant to the role, placed in reading order and taken from whatever the business already has written down. Safety and compliance training appears there with its deadline, and so does a first-week goal, which must be stated concretely.